**I listed the `https_pivot.claude.ai_0*` folders on a user's Windows PC and got several. Which one has the Claude for M365 history from before the update? I figure any of them can be restored.**

Go by the most recent write, and check the format, because one kind can't be restored. Compare the `.indexeddb.leveldb` folders (older format) and any folders named exactly `https_pivot.claude.ai_0` (newer format). The `.blob` folders and `.bak` names in your listing aren't part of the comparison. The earlier store is the one last written just before the history stopped appearing in the add-in.

If that turns out to be a `.indexeddb.leveldb` folder, continue with the restore. If it's a folder named exactly `https_pivot.claude.ai_0`, stop: the restore steps can't restore it.